**After I return my own tool's output, where does the web fetch result show up?**

*Claude asked for a web fetch and my custom tool in one turn. I sent my result back. Where do I look for the fetched page?*

Look at the first block of the next Claude API response. When Claude directly calls a server tool (one Anthropic runs, such as `web_fetch`) alongside a client tool (one your code runs), the server call is deferred until you send the client `tool_result` blocks. The response to that request opens with the deferred result, for example a `web_fetch_tool_result` whose `tool_use_id` is the `srvtoolu_` id from the previous response. Claude's newly generated content comes after that block, and the response carries a fresh `stop_reason`, such as `end_turn`.